Invented content has no place in a law school clinic's practice-area guide. Claude is told to complete each part of the guide using what the supervising attorney said in the interview, and to leave a part blank on one condition only: the supervisor said to. Making up material is ruled out. These instructions come from the `/legal-clinic:build-guide` skill, which is part of the legal-clinic plugin in Anthropic's claude-for-legal repository on GitHub.